`extra_body` is the argument in the OpenAI Python SDK that carries Claude's `thinking` setting to the Claude API's OpenAI SDK compatibility layer. The SDK defines no `thinking` parameter, so the setting travels as an extra field in the request body. This call enables thinking on Claude Sonnet 4.6 with a budget of 2000 tokens, where `client` is an `OpenAI` client whose base URL is `https://api.anthropic.com/v1/`:

```python
response = client.chat.completions.create(
    model="claude-sonnet-4-6",
    messages=[{"role": "user", "content": "Who are you?"}],
    extra_body={"thinking": {"type": "enabled", "budget_tokens": 2000}},
)
```